# Design note: preparing an organization for human-agent teams

**Purpose.** This note collects what a leader can draw from Claude Academy when planning for people and AI agents to work as one team, with Claude Tag as the starting point.

**Framework.** "Building AI-fluent organizations" names three levers that drive organizational transformation with AI:

- **Mindsets:** the mindsets that people hold.
- **Skills:** the AI-related skills that people can use on complex tasks.
- **Access:** the access that people have.

For a leader building a culture of AI fluency, the three function as one system. A plan should therefore treat mindsets, skills and access together, and not as three unrelated projects.

**Preparing the team.** "Building effective human-agent teams (beta)" is the resource for readiness. It examines what is gained by shifting from single-player to multiplayer AI and explains how to prepare a team for that shift. It is labeled beta.

**Working practices.** Once the plan reaches Claude Tag, "Best practices for using Claude Tag" describes how to work with it across an organization. It covers three matters:

1. Setting Claude Tag up where it has context.
2. Writing a task so that it goes well.
3. Moving beyond one-off requests to work that Claude Tag runs on its own.

**Suggested use.** The leader reads the three-lever framework to shape the overall plan, uses the beta resource to get the team ready, and shares the best practices with the people who will be giving Claude Tag its tasks.